**Harness notices in Claude Sonnet 5.5 conversations**

Harness notices are messages, such as reminders, that come from the developer's agent-loop code and not from the user. With Claude Sonnet 5.5, a notice belongs in its own mid-conversation system message, placed after the user's words. A notice and the user's words must never share a block. This arrangement is one of the measures that help prevent Claude Sonnet 5.5 from misreading a genuine user message as a prompt injection.